**Q: I've built plenty of DCFs and I'm reviewing one produced with the dcf-model skill from anthropics/financial-services. Which cash flow mistakes does the skill itself call out?**

Five cash flow projection errors appear in the list of common mistakes in Anthropic's dcf-model skill:

1. Operating expenses based on gross profit instead of revenue.
2. D&A (depreciation and amortization) and CapEx (capital expenditure) percentages misaligned with the business model.
3. Working capital changes that are not properly calculated.
4. Tax rates that are inconsistent between years.
5. Errors in calculating NOPAT, net operating profit after tax.

On the first item, the skill's reasoning is that operating expenses scale with revenue, not gross profit, so tying them to gross profit produces an unrealistic margin progression.